An event-planning company's workspace tidying tool shows staff the banner "Bad input, check your request" whenever a deletion in Claude fails. Staff complain that the input was correct; the project simply still had conversations in it.

The tool branches on `error.type` alone, which hides a distinction in the Claude Compliance API. A 409 Conflict means the request was well-formed and authorized but clashes with the resource's current state. Its body uses the type `invalid_request_error`, the same type that 400 responses carry, so the HTTP status code is what separates the two. In Python:

```python
def banner(status_code, error_type):
    if status_code == 409:
        return "Resolve the conflict, then retry"
    if status_code == 400 and error_type == "invalid_request_error":
        return "The request was rejected as sent"
```

After a 409, the tool should resolve the conflict, for example by detaching child resources, before retrying.